Several automated helpers run in a cloud administrator's environment, one handling invoices and another answering staff requests, and she does not want them all sharing the same broad access. She also wants the rules to depend on which employee is making the request. The Anthropic and Google Cloud webinar "Claude on Google Cloud: Monitoring and Securing Agents at Scale" lists this as one of the things attendees learn. The approach is to give each agent a scoped identity, meaning an identity of its own with limited reach, and then to enforce policies at two levels, per agent and per user. The webinar names three tools for the job: Agent Identity, Cloud IAM, and Agent Gateway. The session is available on demand and concerns Claude agents in production on Google Cloud.